Availability to the organization is required of any entry being added to a Claude Tag Bundle's GitHub repository lists. If the write-access list or the read-only list does not hold the entry yet, the organization has to have it available. The rule governs requests to `POST /v1/organizations/claude_tag/bundles/{bundle_id}/repositories`, the beta Claude API endpoint known as Update Bundle Repositories, which replaces the repositories a Bundle grants Claude access to.